**The `legacy` protocol era in the MCP Inspector**

`legacy` is the default value of the MCP Inspector's per-server `protocolEra` setting, and it stands for the Model Context Protocol as it was before the 2026-07-28 revision. At connect time, a server set to `legacy` receives a plain `initialize` request. The Inspector does no probing at all in this mode, so it sends no `server/discover` probe first. The two alternatives, `auto` and `modern`, have to be chosen deliberately.